Each Friday, Adaeze sits with Claude and walks it through the same chain of requests to review her field's literature: search this, now compare those, now summarize. It is faster than working alone, but progress stops the moment she is called back to the bench. The Claude Academy course AI Fluency for Scientists (beta) describes this limit: in a chat, you direct every step, so the AI saves you time only while you are there. The course's answer is working agentically, which means handing over a whole workflow and knowing whether you can trust the result. Its part called "Learn to work agentically" ends with a tested skill that does some of your work your way and an agent that reports on your field every week.